**A blind spot of `prefix_mismatch_behavior: "error"`**

`prefix_mismatch_behavior` set to `"error"` normally makes the Claude API reject an edited history with a 400 when preserved `thinking` blocks are replayed. It misses one case. If a request both edits earlier content and switches down from Claude Fable 5.1 to an older model that cannot read the blocks, the response lists only `model_binding_mismatch`, the marker for blocks the current model cannot read. The edit has not gone away. It stays in the history and is concealed for that single request.